"Overdue" and "Stale" are the two escalation statuses in the aging analysis of the reconciliation skill in Anthropic's finance plugin. Both apply to reconciling items, meaning differences still open after a ledger balance is compared with a subledger, bank or third-party balance. An Overdue item is 61-90 days old, and the action is to notify a supervisor and document the investigation. A Stale item is 90+ days old and goes to management, because a write-off or an adjustment may be needed.